Whether the instructions in a Claude Code plugin agent's file are complete can be judged by handing the agent a typical task and asking four questions. Did it follow the process steps? Is the output in the correct format? Does it handle the edge cases that the prompt names? Were the quality standards met? The agent-development skill in the plugin-dev toolkit recommends this as the way to test an agent's system prompt.